The response to a resent Create a plugin request in the Claude Platform Plugins API falls into three cases:

* **Success:** The first attempt almost certainly stored nothing, so go on with this new response.
* **`409 plugin_name_taken`:** A plugin already has the name. Inspect it, using `details.plugin_id` if the response has one, to see whether your first attempt made it.
* **Anything else:** Handle it as you would any failed upload, according to its status.